The interview-prep skill in Anthropic's human-resources plugin tells Claude to produce a complete interview kit as its output. The kit has four parts: a panel assignment, which states who interviews for what, a question bank arranged by competency, a scoring rubric and a debrief template. The skill is published in the GitHub repository anthropics/knowledge-work-plugins.